**Q: With the TypeScript Claude Agent SDK, my agent run finished a while ago and the user now clicks "undo". Do I have to send Claude a prompt asking it to revert its changes?**

A: No. If file checkpointing was enabled on the original run, resume the session with an empty prompt, which opens the connection, and call `rewindFiles()` with the checkpoint UUID:

```typescript
const opts = {
  enableFileCheckpointing: true,
  permissionMode: "acceptEdits" as const,
  extraArgs: { "replay-user-messages": null }
};

const rewindQuery = query({
  prompt: "", // Empty prompt opens the connection
  options: { ...opts, resume: sessionId }
});

for await (const msg of rewindQuery) {
  await rewindQuery.rewindFiles(checkpointId);
  break;
}
```

Spreading `opts` keeps `enableFileCheckpointing: true` on the resumed session. `sessionId` and `checkpointId` (the first user message's UUID) are values you captured from the original response stream. The rewind changes files on disk and leaves the conversation intact. Creating, moving or deleting directories isn't undone.